**Q: Our app aborts at startup if `init.plugin_errors` isn't empty. Since upgrading, that check trips for plugins our admin enabled. What changed?**

Version 0.3.323 of the Claude Agent SDK for TypeScript changed `init.plugin_errors` to also list load errors of plugins that managed settings enable. There is a timing catch: a check on that list can trip before the background install of the plugins ends, so your app may be reading it too early. To wait for the install, set this variable:

```
CLAUDE_CODE_SYNC_PLUGIN_INSTALL=1
```

Keep in mind that the list covers more than it did before 0.3.323. A startup check written for an earlier version now also sees errors from plugins that came from managed settings.